**The organization webhooks `create()` method in Python**

`create()` on `client.beta.organization.webhooks` adds an organization webhook endpoint (Claude API, beta) from the Python SDK and returns the new endpoint plus its `signing_secret`:

```python
import anthropic

client = anthropic.Anthropic()

endpoint = client.beta.organization.webhooks.create(
    url="https://example.com/anthropic-webhooks",
    name="Enforcement actions",
    enabled_events=[
        "user_profile.enforcement_action_opened",
        "user_profile.enforcement_action_resolved",
    ],
)

print(endpoint.id)
```

Anthropic doesn't send the two user profile events shown here. For other events, put their types in `enabled_events` instead, for example `external_key.failed` and `external_key.recovered`.